**Questions and answers: combinations that async tools reject or limit**

Async tools are a Claude Messages API feature for tool calls that keep running while the conversation goes on. A running result reports on a call in progress, a late result arrives further on in the conversation, and the wait tool is what Claude calls in order to wait.

*Why does my request with `compaction` return a 400 error when all my calls are finished?*
Compaction on demand isn't available with async tools. The presence of a running result or a late result in `messages` is enough to cause the error, whether or not any call is still active. Compaction at a token threshold does work, because the `compact_20260112` edit is not the `compaction` parameter.

*I added the advisor tool and now get a 400 error. What should I check?*
Look at the advisor's `model`. It has to support async tools in any request that includes the wait tool, a running result or a late result. With such a model, the advisor tool is supported.

*Can I submit async work through batch processing?*
No. Inside a batch, any request that has the wait tool or `status` finishes as an `errored` result.

*Will the SDK tool runner drive the loop for me?*
It won't, as the tool runner isn't available with async tools. Write the loop yourself and call the Messages API directly.

*Can an MCP connector call be async?*
No, and the same goes for calls from server tools and programmatic tool calling. All three can still be used, with limits, in a request that has async tools.